# Questions and answers on `anthropic_beta_vault_credentials`

These answers concern the data source in the Anthropic Terraform provider (public beta) that lists the credentials of a vault.

**Must `managed-agents-2026-04-01` be listed in `betas`?**
No. The data source always sends that value in the `anthropic-beta` header. The optional `betas` argument, a List of String, supplies further values, which are sent in addition to `managed-agents-2026-04-01` and to the `betas` configured on the provider.

**Where are the hosts that receive an environment variable secret listed?**
They are in `items.auth.environment_variable.networking.limited.allowed_hosts`. This List of String names the destination hosts of the outbound requests that the credential's secret is substituted into.

**What does `unrestricted` contain?**
It is the other nested attribute of `networking`, alongside `limited`, and it has no attributes of its own.

**Does `*.example.com` in `allowed_hosts` cover `example.com`?**
It does not. An entry of that kind matches any subdomain of `example.com` but leaves out `example.com` itself.

**How is an entry without a wildcard matched?**
The entry has to match the request host exactly. An entry of `api.example.com` therefore matches a request whose host is `api.example.com`.

**Which attributes sit under `token_endpoint_auth`?**
For a credential that uses OAuth with an MCP server, the path `items.auth.mcp_oauth.refresh.token_endpoint_auth` nests three attributes, named `client_secret_basic`, `client_secret_post` and `none`.